A board at a multinational insurer wants one very large firm to handle strategy, technology and day-to-day operations as the company adopts Claude in many countries at once. On the Claude Marketplace service partners page, Accenture carries the Global Premier label, while many other listed firms are marked Preferred or Select. Accenture describes itself as a global professional services leader that helps enterprises reinvent with AI, cloud and digital technologies. It cites deep industry expertise and 779,000 people, and says it delivers innovation at scale through strategy, consulting, technology and operations worldwide. Those four areas of work, in Accenture's own words, are the ones the board asked a single partner to cover.